**Eligibility list versions in the Claude API**

An eligibility list in the Claude API is published by Anthropic as a series of versions. A list is named by a policy attestation key, a string such as `efs_edc_20261119`. The beta List Eligibility Lists endpoint, `GET /v1/user_profiles/eligibility_lists`, returns the versions of one list, with the most recent at the top. Access is restricted: only platforms that Anthropic has approved for this can call it.

The caller selects the list with the `policy` query parameter, which is a required string. A key that matches no list produces a result with no versions.

Versions arrive in the `data` array as `BetaEligibilityList` objects:

```json
{
  "id": "elst_011CZkZEw1jJdr7oATSiWoB2",
  "created_at": "2026-11-20T17:00:00Z",
  "file": {
    "sha256": "9f86d081884c7d659a2feaa0c55ad015a3bf4f1b2b0b822cd15d6c15b0f00a08",
    "size_bytes": 5641440
  },
  "policy": "efs_edc_20261119",
  "type": "eligibility_list"
}
```

The `type` field never varies; it is always `eligibility_list`. The `id` begins with `elst_` and identifies a single version, so two versions of the same list carry different identifiers. The `created_at` timestamp, in RFC 3339 format, records when Anthropic published the version. The `policy` field holds the attestation key of the list that the version belongs to.

The `file` object, of type `BetaEligibilityListFile`, describes the version's file so that a downloaded copy can be checked. Its `sha256` value is the SHA-256 hash of the file's bytes, written as 64 lowercase hexadecimal characters. Its `size_bytes` value is the length of the file in bytes, 5641440 in the example above.